Skiers whose lift passes fail to scan send messages from the base of the mountain, and a resort coordinator hands those messages out in batches between other duties. A developer is replacing the batches with a router on the Claude API and needs a way to show that the wait has shrunk.

The metric for this is time-to-assignment: how quickly a ticket is assigned after it is submitted. Shorter assignment times generally lead to quicker resolutions and better customer satisfaction. Best-in-class systems often average under 5 minutes, and many aim for near-instantaneous routing, which is possible with LLM implementations.

The developer records the submission time and the assignment time for every ticket and averages the gap. For the model, Claude Haiku 5.5 (`claude-haiku-5-5`) suits ticket routing as the fastest and most cost-effective current model, and at `low` effort it handles simple, high-volume classification requests.